# Briefing: what resets and what persists in the Research Desk

Presenters of the Research Desk workshop, the Claude Managed Agents project under `research-desk` in Anthropic's anthropics/cwc-workshops repository, need to know which state survives their preparation and which actions put it at risk.

**The seed command resets local progress.** Along with analyzing its tickers, `npm run seed -- NVDA AMD --reset` clears `head_session_id`, so the chat with the head of research begins as a new conversation, and clears the coach's progress file. It puts the workshop's TODO stubs back by running these commands, scoped to the research-desk directory:

```bash
git checkout HEAD -- .
git clean -fd src
```

Any uncommitted code changes in that directory are lost. Two things remain because they are gitignored: `outputs/` and `desk.json`, the file that records the ids of the desk's resources.

**The agents and memory store are durable.** They already exist after prep, so the presenter notes warn against clicking **Create your agent** or **Staff the desk** a second time. Re-running either one succeeds, but it produces duplicate resources and a fresh memory store, and the seeded notes are orphaned. The recommended alternative is to open the head of research in the Console and show its versions.

**The deployment carries over as well.** Act 6, "The standing desk", has no stubs to fill, and participants normally open **Deployments → Create weekly memo** and click **Run now**. A presenter whose prep deployment still points at the same resources should only click **Run now** instead of making another. Deployments is a research-preview surface, so 4xx errors call for comparing the request shape in `src/lib/preview.ts` with the current docs.